`startShareView` and `attachShareView` are the two ways to receive another participant's screen share in the Zoom Video SDK for Web, according to the screen share guide in the Zoom plugin of the anthropics/knowledge-work-plugins repository. The first is canvas-based: the app supplies a canvas and the share is rendered onto it. The second is VideoPlayer-based: it returns a VideoPlayer element that the app places in the page. Both are called on the media stream.

```javascript
const stream = client.getMediaStream();

// Canvas-based
await stream.startShareView(receiveCanvas, userId);

// VideoPlayer-based
const element = await stream.attachShareView(userId);
document.getElementById('share-container').appendChild(element);
```